**How Claude tells whether a migration has begun**

Missing artifact paths mean a migration has not started, and the first move is then to run `prompts/00-feasibility.md` and halt at the verdict it gives. Among those paths are `migration/stress-test/`, which holds the report from Step 2; `migration/cost-log.tsv`, which gains a line per sign-off gate from every prompt; and `migration/RULEBOOK.md`, whose Deviation log section is filled in at gates. Claude Code sessions get this instruction from CLAUDE.md, the operating manual of Anthropic's Claude Code Migration Kit.